**Sometimes the transcript fetch for a brand-new cloud session 404s in the Compliance API, then works later with the same ID. Bug?**

That is expected for a remote session, the term for a session that runs in the cloud, while it is `pending`. A session that is still being provisioned has no transcript yet, so its messages endpoint returns 404 until the session starts. A Compliance API 404 on a known ID usually means that the content is gone, but this case is an exception and does not signal deletion. When the session is `pending`, request its messages again once it has started.